**Thinking with tool use: status, ZDR, and platforms**

Thinking with tool use is the Claude feature that combines reasoning blocks with tool calls, and its status is stable. It is eligible for zero data retention (ZDR), with restrictions that apply to Covered Models. The feature is stable on each of these platforms:

- Claude API
- Amazon Bedrock
- Amazon Bedrock (bedrock-runtime)
- Claude Platform on AWS
- Claude Models on Google Cloud (Anthropic managed)
- Claude Models on Google Cloud (Google managed)
- Microsoft Foundry